**Four mistaken beliefs about Claude API bills**

**"Tokens multiplied by the standard rate gives my cost."** That arithmetic fails when a request sets a price modifier. Parameters such as `speed` and `inference_geo` are billed at a premium above the standard rate, and a token count carries no sign of them. Search the code that builds requests for these parameters, and take the rates from Anthropic's current pricing.

**"A refused request costs nothing."** Some refusals on the Claude API are billed. A refusal is identified by `stop_reason: "refusal"` on the response. When such responses make up a meaningful share of traffic, give them their own line in the cost profile; token totals will not single them out.

**"Short answers mean low output spend."** The length of the visible response is only part of the output picture. A profile records that length and the `max_tokens` setting, and then asks what the model does when `thinking` and `effort` are both omitted. If that model's default is to think, the thinking tokens form a hidden output-token line item. The default has to be looked up for the specific model in use.

**"An attachment is a minor part of the request."** Whether that holds depends on how the attachment is sent. Images, PDFs and large files may be entering the context at full size, and the request-building code is where to check. A homework-help application that forwards each phone photo unchanged, for example, should list media as a finding in its profile.